Reformatting, shortening or partially copying Claude's reasoning before sending back a `tool_result` breaks a rule of the Claude API. With thinking turned on, the reasoning that came with a tool request must be returned whole and unchanged, together with the tool results. The API checks that the returned block is authentic by means of a cryptographic value carried with it, the thinking block's signature, so dropping that value is also a mistake.